Marcus, a marketing lead at a bicycle brand, has tried generating slides elsewhere and importing them. The fonts come out wrong, the colors ignore the brand palette, and the charts arrive as flat pictures that he cannot update when a number changes.

Claude in PowerPoint, part of the Claude add-in for Microsoft 365, addresses these complaints from inside the deck. It reads the slide master, the fonts and the color scheme, then builds slides that match them. The charts it generates are native, editable charts, not pasted images, so Marcus can change them later. Claude also operates on whichever slide is selected. To rework only the campaign results slide, Marcus selects that slide in his open presentation and tells Claude what he wants changed.